**Q: I'm new to this. What kinds of work is the Anthropic API's code execution tool meant for?**

When Anthropic announced the tool, which lets Claude run Python in a sandboxed environment, on May 22, 2025, it listed five key use cases:

- **Financial modeling:** generating projections, analyzing investment portfolios and calculating complex financial metrics.
- **Scientific computing:** executing simulations, processing experimental data and analyzing research datasets.
- **Business intelligence:** creating automated reports, analyzing sales data and generating performance dashboards.
- **Document processing:** extracting and transforming data across formats, generating formatted reports and automating document workflows.
- **Statistical analysis:** performing regression analysis, hypothesis testing and predictive modeling on datasets.